Suppose the API rejects a call while Terraform is managing your Anthropic resources, and you want to tell the maintainers. The output shows which endpoint was involved, the error type, and the API's message, along with an identifier to copy into your report. That identifier is the request ID, which the beta Anthropic Terraform provider reports whenever the API returns an error. Include it in an issue opened at https://github.com/anthropics/terraform-provider-anthropic/issues.